`GET /v1/organizations/webhooks`, named List Organization Webhook Endpoints, is a beta Claude API call that returns the webhook endpoints owned by the organization itself. An organization webhook endpoint belongs to the organization rather than to one of its workspaces, so endpoints that belong to a workspace are absent from the results. The call requires the header `anthropic-beta: webhooks-2026-10-07` and works only after Anthropic has turned organization webhook endpoints on for the organization. Organizations with HIPAA readiness enabled cannot use the feature.